**Side by side: leaving Claude Haiku 5.5 or Claude Haiku 4.5 for Claude Sonnet 5.6**

Two Haiku models lead to Claude Sonnet 5.6 by different routes. This table compares selected steps for Messages API code.

| Step | From Haiku 5.5 | From Haiku 4.5 |
| --- | --- | --- |
| Swap thinking budgets for an effort level | Not listed | Yes |
| Remove sampling parameters such as `temperature` | Not listed | Yes |
| Replace assistant prefills and the `output_format` parameter | Not listed | Yes |
| Check tool input parsing, and remove unneeded beta headers | Not listed | Yes |
| Replay stored conversations through the account that produced them | Not listed | Yes |
| Keep batch requests within 128,000 output tokens | Yes | Not listed |
| Apply system prompt or tool changes in new conversations | Yes | Not listed |
| Replace an advisor that Sonnet 5.6 rejects, and expect encrypted advice | Yes | Yes |

The Haiku 4.5 column is longer in request settings. Its budget and sampling steps also apply to Claude Sonnet 4.6, 4.5 and 4. The prefill, parsing and header steps are shared with Sonnet 4.5 and Sonnet 4, while `output_format` is shared with Sonnet 4.5 alone.

Haiku 5.5 shares its batch limit with Claude Sonnet 5.5, 5 and 4.6, and its new-conversation rule with Sonnet 5.5.

Both routes include two conversation rules. An application that returns thinking blocks to Sonnet 5.6 must leave earlier turns, the system prompt and the tools as they were. When a conversation switches from one model to another, the request should carry its full history.